A university help desk lead wants an internal page that shows who belongs to each department's set of Zoom users, who runs it and how it is configured. The page only displays information and never changes anything.

The permission that fits is `group:read:admin` ("View groups"), one of Zoom's classic OAuth scopes, the named permissions an app holds. According to the classic scopes reference in the Zoom plugin for Claude (`anthropics/knowledge-work-plugins` repository), it is associated with eight APIs:

- List groups
- Get a group
- List group members
- List group admins
- List group channels
- Get a group's settings
- Get locked settings
- Get a group's webinar registration settings

All eight are list or get operations. They cover the membership, the admins and the configuration that his page shows, and none of them creates, updates or deletes anything.